Claude's in-place draft editing, which belongs to the Artifacts feature, spares the user two chores when asking for a change. According to Anthropic's changelog, "You don't have to switch apps or describe which paragraph you mean." The draft sits beside the chat, and the user marks the part to be changed directly on it before typing the request.